**How does the Enterprise Search digest decide that something is a to-do for me?**

The digest skill in Anthropic's Enterprise Search plugin has Claude extract key items from all gathered activity and sort them into four categories: Action Items, Decisions, Mentions and Updates. To-dos fall under Action Items, which the skill defines as four kinds of thing:

- Direct requests made to the user, signalled by phrases such as "Can you...", "Please..." or "@user"
- Tasks assigned or due soon
- Questions awaiting the user's response
- Review requests

The skill's notes say action items should always be listed first, because they are the most actionable part of a digest.